Darnell coordinates volunteers for a food bank and has to remind a long list of people about Saturday's shift. Dialing each one takes his whole afternoon, and he wants a way to halt the calls midway if the shift gets cancelled.

Through the ThunderPhone connector, Claude can place outbound calls and run calling campaigns on ThunderPhone, a voice AI platform for phone agents that answer and place real calls. A campaign is a run of calls to a set of contacts, and it comes with pause and stop controls, so Darnell could hold or end it if plans change. One condition applies before any dialing: ThunderPhone's listing states that "Outbound calling requires consent from the people you call." Darnell therefore needs each volunteer's consent before his agent phones them.